For Shopify stores, the inventory-planner skill in Anthropic's Small Business plugin leaves cancelled and refunded orders out of units sold. It also watches for bundles and kits, since selling a bundle consumes the stock of its components. If the store uses bundles, Claude is told to ask how components are tracked before trusting the numbers.